One return type, `BetaManagedAgentsAgentsPageCursor`, covers two different listings in Anthropic's TypeScript SDK. The first is the list of agents from GET /v1/agents. The second is the list of a single agent's versions, fetched from GET /v1/agents/{agent_id}/versions. To get those versions, pass the agent's ID to the beta method `client.beta.agents.versions.list`.

```ts
// Both return BetaManagedAgentsAgentsPageCursor
client.beta.agents.list({ ...params })
client.beta.agents.versions.list(agentID, { ...params })
```